**Q: So Curative has an AI negotiating with medical practices. I keep wondering what happens when the practices get their own AI. I'd heard Curative's CEO would actually welcome that. True?**

That's accurate. Fred Turner, CEO of the health insurer Curative, expects agents on the provider side too, and he hopes providers will use them to negotiate contracts. A large share of the claims disputes that Curative receives already appear to be written by agents. Turner gave his reasoning this way: "There's a clearing price, and the faster you find the clearing price, everybody can get on with providing care." On its own side, Curative negotiates provider contracts through Gwen, an agent built on Claude.